Kwame wants to pilot Amplitude questions with a single pricing channel before the rest of his logistics company gets access. He expects to finish the login first and choose channels afterward.

That order would skip his pilot. In Claude Tag, the first credential added for a service from the **Claude's connectors** tab is on in every workspace and channel as soon as it is saved. With **Sign in to Amplitude as Claude**, the connector is saved when the sign-in completes and the window closes, so no pause exists between approving access and the connector going live everywhere.

Since this is his organization's first Amplitude credential, Kwame should work out where the new connector applies before clicking **Sign in with Amplitude**. Members of any channel where it's on can ask Claude to use whatever the signed-in Amplitude user can reach.